**Beta badge, Beta token and Tunnel token as routing signs**

A **Beta** badge, a **Beta token**, or the absence of a **Connect tokens** section on a compromised Claude Enterprise MCP tunnel's page sends you to the research preview tunnel response first, unless that response is what directed you to the compromise steps. A **Tunnel token** appears in place of a banner or **Beta token** when the organization has no access to MCP tunnels. If its value can be shown, use the steps for "This is a beta tunnel." If it can only be rotated, use the **Beta token** steps.